A developer creating a restaurant menu-costing app is designing the upload screen. Chefs will hand over supplier price lists, dish photos and recipe notes for Claude to process with code, and she has to decide which formats the file picker accepts.

The feature behind this is the Claude API's code execution tool, which lets Claude run code in a sandboxed container on Anthropic's infrastructure. It supports three groups of files for upload:

- Data files: CSV, Excel (.xlsx and .xls), JSON and XML
- Images: JPEG, PNG, GIF and WebP
- Text files: .txt, .md, .py, .js and similar

She can configure the picker from those groups. A supplier's .xls price list or XML export belongs to the data group. Dish photos in JPEG or WebP are supported images. Recipe notes saved as .txt or .md count as text, as does a .py costing script.